`createBarChart(canvasId, labels, data, options = {})` is the bar chart function in the build-dashboard skill, from the data plugin in Anthropic's knowledge-work-plugins repository. It picks the chart's orientation itself. The bars run horizontally when `options.horizontal` is set or when there are more than 8 labels, and they are vertical otherwise. Orientation is applied through the Chart.js `indexAxis` option, which becomes `'y'` instead of `'x'`.

```javascript
const isHorizontal = options.horizontal || labels.length > 8;
```

```javascript
indexAxis: isHorizontal ? 'y' : 'x',
```